**Supplying your own Claude Code or Bun binary**

Nix and NixOS manage packages differently, Docker containers may ship with executables already installed, some builds require specific versions, and some bugs need a particular version to debug. In such setups a workflow can provide its own executable, which must exist in the GitHub Actions environment because automatic installation is then skipped. Runtime errors may follow from an incompatible Bun, and an older Claude Code may cause trouble when newer features are used. Claude Code Action takes the paths through `path_to_bun_executable` and `path_to_claude_code_executable`:

```yaml
- uses: anthropics/claude-code-action@v1
  with:
    anthropic_api_key: ${{ secrets.ANTHROPIC_API_KEY }}
    path_to_bun_executable: "/path/to/custom/bun"
    # ... other inputs
```